**One small thread pool for streams and ordinary async calls?**

Picture a pool of four threads serving both streaming and non-streaming async Claude API calls in a Java application. Four concurrent streams would each hold a thread until finished, leaving nothing for the remaining async calls, which would be delayed. The Anthropic Java SDK keeps these roles in two settings, so avoid passing one bounded executor to both: stream handlers use `streamHandlerExecutor`, while starting requests and processing responses falls to the executor given to `completionExecutor`.